> Do permission prompts for MCP servers come through as `agent.custom_tool_use` like everything else?

They use different events. In Claude Managed Agents (beta), a built-in tool's call arrives as `agent.tool_use` and an MCP tool's call as `agent.mcp_tool_use`. The ones asking for confirmation have `evaluated_permission` set to `ask`. A client whose only tool branch is `agent.custom_tool_use` never answers them, so add a branch for those two event types if your agent's built-in or MCP tools request confirmation.

Put a real decision in that branch. Approving every call would make the `always_ask` policy behave exactly like `always_allow`, which removes the check the policy was set to provide. Filter on `ask`, decide each call on its merits, and allow or deny accordingly.